**Same tool names on every call, yet the diff of my requests says `tools` changed. How?**

Names are only part of a tool. A description or schema rendered with something dynamic also changes it, as in this line from `prefix_diff.py`, a script that compares consecutive captured requests:

```text
tools: lookup_order description changed at char 23: "...order by id." -> "...order by id. Today is 2026-09-02."
```

On Claude API models with preserved thinking, such as Claude Sonnet 5.5, each `thinking` block is bound to the tool set, so `tools` should not differ between request 1 and request 2. The other source of drift is a list built from live state: connected MCP servers, plugins, permissions or a feature flag. Array order is ignored, because tools are compared as a name-keyed set.